**New to user profiles on Claude Platform. Where does a profile say whether Anthropic has taken action on it, and what values should I expect?**

Look at two fields, `enforcement_status` and `enforcement_actions`. Each user profile carries them in create, retrieve, update and list responses. `enforcement_actions` lists the open actions, meaning restrictions or bans, and `enforcement_status` sums them up in one value:

* `unrestricted`: the profile shows no open action.
* `restricted`: one or more actions are open, and none is a ban.
* `banned`: a ban is open.

A profile with both a restriction and a ban open would read `banned`, since `restricted` applies only when no ban is among the open actions. On Claude Platform on AWS, these fields don't always report actions.